The retry question is part of Step 0 in `/claude-api hillclimb`, asked before any tuning of a Claude-powered app starts. It has two parts. First, does the eval runner retry cases that fail? Second, if it does, which attempt provides the grade, the transcript and the usage that end up in the results? The developer's answers establish what each row of per-case output actually represents.